**Several agents, one MCP server: telling them apart**

When multiple agents call the same MCP server, the receiver may need proof of which one is behind a given call. Self-hosted Claude Managed Agents can supply it by sending a signed token with a short lifetime along with the agent's MCP calls. The hosted service doesn't have this optional feature, which goes by the name agent tokens.